**Q: Did Anthropic add anything for seeing Microsoft's file sensitivity labels in Claude, and when?**

Yes. On Dec 9, 2026, Anthropic announced in the Claude changelog that the Compliance API now shows Microsoft Purview sensitivity labels. The entry was marked as a beta and listed under the Claude product and the Enterprise account type. According to the announcement, eligible Claude Enterprise organizations can get the Purview sensitivity labels of uploaded files through the Compliance API. Two conditions apply: the feature was released in beta, and it is for eligible Enterprise organizations. The labels come from the uploaded files themselves, which are Word, Excel, PowerPoint, and PDF files that members add to a chat or project.